**Right after tool results, I drop a bare system message like "Refund approved." Fine to leave as is on Claude Opus 5.6?**

Add an introductory line to it. A system message that follows tool results and carries a decision or a handoff note should have one on Claude Opus 5.6, and "Refund approved." is a decision. The same goes for a note that hands work from one agent or step to the next. This item in the migration checklist isn't tied to a particular starting model, so it applies whether your Messages API code ran on Claude Opus 5.5, an earlier Opus model, or Claude Sonnet 5 or later. Search your code for system messages sent after tool results and update the ones that fit.